**Worked example: a blind listening study with Woodstitch**

Suppose a developer has text-to-speech audio and wants people to judge it. Woodstitch — Human TTS & Voice AI Evals, a plugin in the Claude marketplace on claude.com, is built for this case: paid human listeners assess the user's audio blind.

*Choosing the evaluation.* The developer can pick from pairwise preference, MOS (mean opinion score), CMOS (comparative mean opinion score) and human-vs-AI detection. In this example the developer selects pairwise preference. Woodstitch reports its results with confidence intervals.

*Getting a price.* Calling `create_eval` creates the study and prices it. This step carries no charge, so the developer sees a quote without spending anything.

*Spending credit.* The developer approves the quote, and `start_eval` is then called. Unlike the previous tool, `start_eval` spends account credit, and it does so up to the quote that the developer approved.

*Stopping the study.* If the developer decides that the study should not continue, `cancel_eval` is the tool that stops it.

*Removing a file.* An uploaded file that is no longer wanted can be deleted with `delete_file`. Like `cancel_eval`, it is one of the Woodstitch tools that act on the user's account.